**Issuer and service account exist. What links them?**

*Claude Admin API, Python. I registered GitHub Actions for workload identity federation and made a service account. How do I connect the two?*

Create a federation rule, using an `org:admin` OAuth token. With `issuer` and `sa` as the objects you already created:

```python
client.beta.organization.federation.rules.create(
    name="gha-deploy",
    issuer_id=issuer.id,
    match={"audience": "https://api.anthropic.com",
           "claims": {"repository_id": "<repo-id>", "repository_owner_id": "<owner-id>",
                      "ref": "refs/heads/main", "event_name": "push"}},
    target={"type": "service_account", "service_account_id": sa.id},
    workspace_id="wrkspc_...",
    oauth_scope="workspace:developer",
    token_lifetime_seconds=600,
)
```

Here `issuer_id` points to the issuer, `match` states the conditions a workload must meet, and `target` names the service account. The remaining arguments set the workspace, the OAuth scope and the token lifetime in seconds; `"workspace:developer"` and `600` are example values.